`Anthropic.Models.Messages.Batches` and `Anthropic.Models.Files` are placed differently in the Anthropic C# SDK for the Claude API. The first contains the Batch API types and sits under the Messages namespace. The second contains the Files API types, used with `client.Files`, and is a namespace of its own rather than a child of Messages.

```csharp
using Anthropic.Models.Messages.Batches; // Batch API types
using Anthropic.Models.Files;            // Files API types (client.Files)
```